Configuration updates from the Enterprise Admin Console, where Anthropic hosts an organization's Claude Desktop 3P settings, reach the app at three moments. Claude Desktop picks up changes when it launches. While it is running, it checks again about every 10 minutes by default, and it also checks after the device wakes. Some of the changes it finds apply right away, while others need a relaunch.